By the time a grades 6–8 science unit ends, the class consensus model should visibly show how understanding progressed from lesson to lesson. It gets there through cumulative revision: students rework their individual model, the shared one or both, noting what has become explainable and what remains unexplained. That expectation is a non-negotiable attached to the Model Revision phase in the science reference of `k12-lesson-plan-creation`, a skill published in Anthropic's k12-teacher-skills repository.